Claude is designed to excel in a variety of tasks, and for five common use cases Anthropic publishes in-depth production guides on how to build them:

- **Legal summarization:** summarizing legal documents.
- **Commerce agent:** shopping and merchant agents.
- **Ticket routing:** classifying and routing support tickets at scale.
- **Content moderation:** content filtering and general moderation.
- **Customer support agent:** intelligent, context-aware chatbots.